If earlier files have vanished from `/workspace` after a Docker Compose rollback of self-hosted Claude Managed Agents, and newly written files disappear whenever the sandbox stops, look at the release number. The older files are recoverable, because the volumes that hold them are still on disk and can be copied from. The cause is that session volumes aren't mounted by release 0.16.x or any release before it.